**Annotated script: printing every Claude Enterprise custom role with its actions**

This Python SDK script combines two Admin API reads for a Claude Enterprise (claude.ai) organization. Both accept an Enterprise Admin API key with the `read:members` scope.

```python
client = anthropic.Anthropic()

for role in client.beta.organization.rbac_roles.list(limit=20):
    print(f"{role.id}: {role.display_name}")
    permissions = client.beta.organization.rbac_roles.permissions.list(role.id, limit=20)
    for permission in permissions:
        print(permission.action)
```

**Outer loop.** `rbac_roles.list` calls `GET /v1/organizations/rbac_roles`. It returns `rbac_role` objects with `id`, `display_name`, `created_at` and `updated_at`, and no permissions. For a single known role, `client.beta.organization.rbac_roles.retrieve("rbac_role_01CdEfGhIjKlMnOpQrStUv")` calls `GET /v1/organizations/rbac_roles/{rbac_role_id}` under the same scope.

**Inner loop.** `permissions.list` calls `GET /v1/organizations/rbac_roles/{rbac_role_id}/permissions`. Rows for features that are not enabled for the organization are omitted. A page can therefore hold fewer than 20 rows while `has_more` is `true`, and a short page is no evidence that the list has ended.

**What the output hides.** The script prints only `action`, which is half of a permission. The other half is `resource`: the organization's product features, a connector tool, a connector OAuth scope, one connector, or every connector. A printed line reading `use` says little until it is matched with its resource. The full row behind such a line can look like this:

```json
{
  "type": "rbac_role_permission",
  "resource": {
    "type": "connector_tool",
    "connector_id": "mcpsrv_01WxYzAbCdEfGhIjKlMnOp",
    "tool_name": "search_tickets"
  },
  "action": "use"
}
```

That row lets the role use one tool, `search_tickets`, on the connector identified by `connector_id`.